Managed MCP servers, the connectors that an administrator deploys for Claude Desktop on 3P, are added wherever the configuration is managed. There are three places:

- **Enterprise Admin Console**: open **Organization settings**, go to the **Connectors** page under **Desktop 3P**, and under **Managed MCP servers** click **Add > Blank**.
- **In-app configuration window**: go to **Connectors** and click **Add server**.
- **MDM or a bootstrap server**: add an entry to the `managedMcpServers` key.